`screenshot-reference-match` is a skill in the AppScreens plugin listed in the Claude marketplace. It takes a supplied reference, either a screenshot or a piece of listing artwork, and rebuilds it as native, editable AppScreens layers. The skill is meant for close matches, and the starting points named for it include Create with Agent and copied Inspiration references.